What counts as "the same file" when the link in an earlier message has to change? On Claude models with preserved thinking, the Claude API answers by looking at fetched bytes. If a contract PDF was attached on turn one through a signed URL that has since expired, you can re-sign it and resend the history, and Claude's thinking after that message stays valid. Identical bytes satisfy the prefix check, the test a request fails when edits to earlier content have invalidated thinking. Different content behind the link would not match.